**Worked example: a workflow fix through Claude Tag**

A team's Slack channel has a bundle, a set of access grants, that holds `acme/billing` at **Read and write**. Priya wants Claude Tag to repair a CI workflow and writes:

> In acme/billing, the test workflow points at a folder we renamed. Fix it and open a pull request.

Naming the repository matters. The bundle only makes `acme/billing` available to the channel, and the session starts with nothing checked out. Had Priya omitted the name, someone in the thread would have needed to tell Claude which repository to add.

Claude clones the repository and edits the file under `.github/workflows/`, which it can change like any other file. Pushing the branch triggers any `push` workflows, and opening the pull request triggers `pull_request` workflows, exactly as for any other author.

One job fails. Claude can read runs, jobs, logs, and artifacts, so it follows the CI and reports the failure in the thread. Priya asks for a retry, and Claude re-runs the failed jobs. The same access level would let it cancel a run in progress, dispatch a `workflow_dispatch` workflow, delete runs, logs, or artifacts, or enable or disable a workflow. With a **Read-only** grant, Claude could have read those runs but changed none of them.

The target branch requires one approving review. Claude is the pull request's author, so GitHub's ban on self-approval applies to Claude and leaves Priya able to approve and merge by herself. A team that wants another reviewer has to require the second review in GitHub.